**Q: Why did the session in the single-agent-loop-kit as-tool run have to add a sentence to the router's prompt?**

The reason is the order of work. The as-tool run of the support-desk example in anthropics/single-agent-loop-kit made only one change, and it made it out of worklist order: calling the `diagnostics` subagent as a tool came before any fold. The router, the main agent that hands work to subagents, was therefore still a router. Its prompt forbids answering the customer, so the session added one sentence that let it ask for a serial number. The run's README lists the single, out-of-order change among the things that limit what this run shows.